Cloud Application Administrator is an example of the Microsoft Entra role needed to run the first Azure setup command when linking a subscription in Anthropic's Verification Portal. The second command is run by a subscription owner. If the cloud admin is someone other than you, send them the commands, and for Azure include the directory (tenant) ID. For AWS, the commands appear when you click **Or use the AWS CLI**.